`client.messages.stream()` in the Anthropic Python SDK can be used without handling any events. Inside the `with` block, `get_final_message()` has the SDK consume the stream and return the complete `Message` object, identical to the result of a non-streaming call. This suits long Claude API requests with a large `max_tokens` value:

```python
import anthropic

client = anthropic.Anthropic()

with client.messages.stream(
    max_tokens=128000,
    messages=[{"role": "user", "content": "Write a detailed analysis..."}],
    model="claude-sonnet-5",
) as stream:
    message = stream.get_final_message()

print(next(block.text for block in message.content if block.type == "text"))
```